Every time Claude Code finishes editing her data pipeline, Priyanka types the same request: run the scanner tool on the server she already connected. The tool lives on an MCP server (a server that offers tools over the Model Context Protocol), and she keeps forgetting to ask.

An MCP tool hook removes the manual step. It is a Claude Code hook with `"type": "mcp_tool"` that calls a tool on a configured MCP server when an event fires. Beyond the fields common to all hooks, two are required: `server`, the configured server's name, and `tool`, the tool to call there. Two are optional: `input`, the arguments for the tool, and `onFailure`, which is `"continue"` or `"block"`.

```json
{
  "type": "mcp_tool",
  "server": "my_server",
  "tool": "security_scan"
}
```

Priyanka places this handler under `PostToolUse` with the matcher `Write|Edit`.